**Our company just moved us to Claude Enterprise and I've clicked around everywhere, but I can't find skills. Is there a toggle I'm missing on my end?**

On Team and Enterprise plans, skills depend on two organization-level switches: **Cloud code execution and file creation**, and the switch for plugins and skills. Both must be on. Ask an Owner to turn them on under **Policy** in **Organization settings** (claude.ai/admin-settings/skills?tab=policy).

Enterprise adds one more condition. If you have custom roles, at least one of your roles must include **Code execution and file creation**. So if the Owner confirms that both switches are on and skills still don't appear, have your roles checked next. Skills need these capabilities because they run in Claude's code sandbox.